**Walk me through the clicks for agreeing to the Enterprise Frontier Safeguards terms. I signed in to the Claude Console from AWS as Admin.**

If your Anthropic account team has already given your organization access, there's nothing to click. Otherwise, for Enterprise Frontier Safeguards (EFS, in beta) on Claude Platform on AWS:

1. Open the Programs page at platform.claude.com/settings/programs.
2. Find the **Enterprise Frontier Safeguards** card and click **Accept terms**.
3. If that button isn't there, click **Open Verification Portal** on the same page, then click **Accept terms** in the portal.

The Verification Portal can ask you to confirm the program requirements before you accept. Be aware that accepting turns on the Compliance API for your organization and for other eligible organizations linked to your portal profile.